**Is there a dry run for context editing? I'd like to know the post-edit prompt size before I commit to settings on the Claude API.**

Use the token counting endpoint as the dry run, since it supports context management. Context editing is the beta feature (header `context-management-2025-06-27`) that clears old tool results or thinking blocks on the server before Claude reads the prompt. Pass the token counter the same `context_management` edits that you plan to put on the real request, and it returns a pair of numbers:

```json
{
  "input_tokens": 25000,
  "context_management": {
    "original_input_tokens": 70000
  }
}
```

The top-level `input_tokens` is the size once the edits have been applied. The nested `context_management.original_input_tokens` is the size before anything was cleared. In this example, a 70,000-token prompt shrinks to 25,000 tokens.